AnythingMCP, a Claude marketplace plugin that turns business APIs into tools for Claude, states on its listing that "Your credentials stay yours". By its account, every call runs with the API keys or OAuth tokens that the user configured, and it runs inside the user's own workspace. The listing also says there is a per-tool audit log for these calls.